**Naming a specialist, a versioned specialist or an advisor**

How a team member is written depends on what the coordinator needs from it. For a specialist agent identified by ID alone, a bare string such as `"agent_01Res..."` is enough. When the version matters too, the entry becomes `{"type": "agent", "id": "agent_01Aud...", "version": 3}`. For a more capable model to consult mid-turn, the entry is `{"type": "advisor", "model": ...}`. In Claude Managed Agents, under the `managed-agents-2026-04-01` beta header, all three shapes can sit together in the coordinator's `multiagent.agents` array.